**Q: Minimum purchase on the Claude Tag credits screen? How's it charged?**

The minimum is $5. Step 3 of setup for Claude Tag (Claude working in your team's Slack channels) is Buy usage credits. You type an amount of $5 or more and confirm the total, and `Buy now` charges your saved card. The credits load your organization's usage balance, which Claude Tag's channel messages and tool actions draw from. If you'd rather not buy during setup, you can skip the step and fund the balance later from the Usage page, but Claude Tag stays silent in channels until the balance is funded.